**Proxy rejects IP addresses, but you need `NO_PROXY` (Claude apps gateway)**

Some forward proxies reject a `CONNECT` request that targets an IP address. On a Claude apps gateway, proxy-only egress addresses that by sending unresolved hostnames, but it stays off unless `NO_PROXY` and `no_proxy` are empty. If you can't give up your `NO_PROXY` entries, have the gateway name your identity provider's hosts to the proxy instead. This setup is called connecting to the IdP by hostname, uses `CLAUDE_GATEWAY_IDP_CONNECT_BY_HOSTNAME=1`, and requires v2.1.331 or later. Be aware that the address check for those hostnames then becomes the proxy's responsibility.